**`networking` on an `environment_variable` vault credential**

`networking` sets the outbound hosts on which an `environment_variable` credential's secret is substituted into an agent's requests. It is part of `auth` in the Claude API's beta endpoint `POST /v1/vaults/{vault_id}/credentials` and has two types. With `"unrestricted"`, substitution happens on any host that the session's Environment network policy permits egress to, and that policy is the only boundary on where the secret can reach. With `"limited"`, substitution happens only on requests to the hosts in `allowed_hosts`.

```json
{ "networking": { "type": "unrestricted" } }
```

```json
{ "networking": { "type": "limited", "allowed_hosts": ["api.example.com"] } }
```